The `v1.x` maintenance branch is the planned destination for the existing Model Context Protocol (MCP) Inspector, which lives on the `main` branch of `modelcontextprotocol/inspector`. Deprecating that existing Inspector and migrating it to `v1.x` falls within the scope of the MCP Inspector V2 Working Group. The charter adopted on 2026-04-11 listed the migration with the status Planning, owned by the WG Leads.